**Two teammates send nearly identical cURL requests to the Claude API, and only one of them sets `anthropic-workspace-id`. Who has it right?**

Possibly both of them, because the answer depends on the scope of each person's API key. A key scoped to the whole organization requires the `anthropic-workspace-id` header, whose value is a workspace ID of the form `wrkspc_...`. The requirement is tied to that kind of key, so compare the two keys before you compare the two scripts.

One exception overrides the key's scope. Admin API requests refuse `anthropic-workspace-id`, so even the teammate with an organization-wide key has to drop it there. On a Messages request, that teammate adds:

```bash
-H "anthropic-workspace-id: wrkspc_..."
```